**First time with Docker here. I started self-hosted Claude Managed Agents in the background and got my prompt back. How do I watch what the server is doing, and how do I get out again?**

Ask Compose for the log of the server's service, which is named `cma-server`. From the release archive's `compose` directory, run:

```bash
docker compose logs -f cma-server
```

The command keeps following the log, so it doesn't return you to the prompt by itself. Wait until a line containing `msg="cma-server listening"` shows up, and then press Ctrl+C to stop following. Your next step is the readiness check at `http://127.0.0.1:8400/cma-server/readyz`, where a ready server answers with `"status":"ready"`.